**Q: Claude kicked off a command in the background in VS Code. Can I watch what it's printing, and can I kill it?**

Both are possible in the new look of Claude Code in VS Code. Claude Code 2.1.334, released December 1, 2026, gave background work a Show output link, which opened the live output along with Stop. Use that link to follow the output as it arrives, and press Stop to end the work.

Two related details arrived in the same release. Rows for background work began naming the command, which helps you pick the right one, and monitor events began showing the line that they caught. These improvements were made for the new look.